`/wasted-spend` is a command in Windsor.ai for Social Ads, the paid social plugin that Windsor.ai lists in the Claude marketplace. It looks across all connected ad platforms for ad spend that is not converting. The command can also fix what it finds, but it does so only after the user approves.

```
/wasted-spend
```